# Decision guide: how should a self-hosted runner wrapper launch Claude Code?

In a Claude Code self-hosted environment (public beta on Team and Enterprise plans), the runner starts your wrapper script, and the wrapper starts the Claude Code process, known as the child. The launch method determines how much you must preserve by hand.

**The wrapper only prepares things and has nothing to do afterward.** Use `exec "$CLAUDE_RUNNER_CLAUDE_BIN" "$@"`. This one line keeps:

- the full managed environment, server-provided variables included;
- stdin, which delivers token rotations and session-end signals;
- file descriptor 3, the pipe of activity signals behind the runner's idle and startup timeouts, which a wrapper may not close or reuse;
- the system prompt flags. Runners on v2.1.281 or later pass `--system-prompt-file <path>` or `--append-system-prompt-file <path>`, pointing into `CLAUDE_CONFIG_DIR`, and older runners passed the text inline. A session that loses a file flag runs without the instructions the control plane sent.

**The wrapper must outlive the launch, as with a teardown trap.** Background the child, but save stdin on descriptor 9 and give it back. Replace `teardown` with your cleanup command.

```bash
exec 9<&0
"$CLAUDE_RUNNER_CLAUDE_BIN" "$@" <&9 9<&- &
CHILD=$!
trap 'teardown' EXIT
wait "$CHILD"
```

**The wrapper spawns the child some other way.** Forwarding the full environment becomes your job. A rebuilt environment needs, among others, `SESSION_INGRESS_URL` and `CLAUDE_RUNNER_API_BASE_URL`, which give the Anthropic API address for session-scoped calls. Runners supply the latter to wrappers from v2.1.339. Also carry `CLAUDE_CODE_RUNNER_FORWARDER_ORIGIN`, which when set holds the address of the runner's proxy-authorization listener and needs v2.1.339 or later on both runner and child.

In any of these designs you may redirect the child's stdout.